**How to set up Claude Cowork for a sales call prep sheet**

These steps prepare Claude Cowork to write a prep sheet for a meeting with an account called Northwind.

1. **Add the Sales plugin if you can.** It includes the `/call-prep` skill. If your admin manages plugins and this one isn't available yet, move on, because the prompt in step 5 works without it.

2. **Connect your tools.** A connector lets Claude work directly with one of your systems, and you add one for each tool you want Claude to use. Connect Salesforce and Google Drive. Apollo is optional, and it surfaces recent intent signals and contact changes so the sheet is current. Permissions and access stay under your control.

3. **Set a working folder.** Drag the files you'll use into one folder on your machine, then point Claude at it in Cowork's chat bar. Claude reads from this folder and writes the finished sheet back into it.

```
Accounts / Northwind / calls
  mutual-action-plan.xlsx
  call-notes-apr10.docx
  proposal-v2.pdf
```

4. **Create a project if this is routine.** When you prep calls regularly, create a project from the folder. Your account context, instructions and memory then stay attached.

5. **Send the prompt.**

```
I'm meeting Northwind tomorrow. From the Salesforce record, the last three Gong transcripts, and the mutual action plan, write the prep sheet: where the deal is, what they care about, the two or three asks I should make on this call, and the likely objections with our response.
```

When Claude finishes, open the Northwind calls folder to read the sheet.